Progress on a real-estate search assistant should appear step by step while Claude checks listings and then commute times. The agency keeps Java, PHP and Ruby front ends, and its developers want to see each reply as the conversation advances.

The tool runner (beta) on Claude Platform yields Claude's messages one at a time. When a message requests a tool, the runner executes it, sends the result back and yields Claude's next message. Each SDK consumes the runner with its own idiom:

```java
for (BetaMessage message : runner) {   // runner is a BetaToolRunner
    IO.println(message);
}
```

```php
foreach ($runner as $message) {
    // inspect $message->content
}
```

```ruby
runner.each_message do |message|
  # inspect message.content
end
```

Looping stops when Claude returns a message without a tool use, or when an iteration cap is reached if one is set: `.maxIterations()` in Java, `maxIterations` in PHP, `max_iterations` in Ruby. A `break` ends it earlier.